**From assisted analysis to autonomous agents in finance**

Anthropic published "Building AI agents for financial services" on October 30, 2025, filing it under the Claude Platform product. The article covers how financial institutions deploy autonomous AI systems to improve operations while navigating regulatory complexity and risk.

The article draws a line between two kinds of enterprise AI. Generative AI tools depend on constant human input and oversight. AI agents, which it says are replacing them, are autonomous systems that handle long-running, context-heavy tasks with minimal, if any, intervention. Finance benefits in particular, Anthropic argues, because its data often lives in fragmented systems that do not talk to each other. An agent can ingest information from multiple unrelated sources and process transaction records, market data and regulatory documents.

A risk assessment shows the difference. In the manual version, an analyst pulls data from five different systems, reviews it and updates the assessment. In the agent version, the agent monitors transaction patterns across those systems, recognizes concerning trends, drafts updated risk recommendations based on current regulations, and routes them to the right analyst for approval. Coordination and analysis belong to the agent, and the final decision stays with the analyst.

Anthropic gives the underlying gap a name: the "process completion problem." Information alone does not finish a financial workflow. Completing a transaction and maintaining compliance require actions taken across multiple systems, and the article says agents can bridge those gaps.